**Q: I run Claude Code without a terminal. If someone writes our proxy as a bare `host:port`, I want startup to halt. How?**

Use `CLAUDE_CODE_DISABLE_PROXY_SCHEME_REPAIR`. When this environment variable is `1`, Claude Code stops at startup on a plain `host:port` value in `HTTPS_PROXY` or `https_proxy`, even when it starts with no terminal.

```bash
export CLAUDE_CODE_DISABLE_PROXY_SCHEME_REPAIR=1
```

Two conditions apply. Claude Code ignores the variable in project and local settings, so adding it to either of those has no effect, and exporting it in the shell that launches `claude` avoids that problem. It also requires Claude Code v2.1.327 or later.